**Image pushed, secrets created, Cloud SQL up. What's the actual command to get Claude apps gateway running on Cloud Run?**

The Google Cloud worked example deploys it with internal-only ingress using the command below. Treat it as a starting point to adapt, since the example is not a supported production deployment.

```bash
gcloud run deploy claude-gateway \
  --image="${REGION}-docker.pkg.dev/${PROJECT_ID}/claude-gateway/gateway:<version>" \
  --region="$REGION" \
  --service-account="claude-gateway@${PROJECT_ID}.iam.gserviceaccount.com" \
  --min-instances=1 \
  --max-instances=8 \
  --timeout=3600 \
  --ingress=internal \
  --network="$VPC" --subnet=cc-gateway-subnet --vpc-egress=private-ranges-only \
  --set-secrets=/etc/claude/gateway.yaml=gateway-config:latest,GATEWAY_JWT_SECRET=gateway-jwt-secret:latest,OIDC_CLIENT_SECRET=gateway-oidc-client-secret:latest,GATEWAY_POSTGRES_URL=gateway-postgres-url:latest \
  --no-invoker-iam-check
```

`$VPC` is the network that holds the Cloud SQL private IP, and `$PROJECT_ID` and `$REGION` name your project and region. The `--set-secrets` flag mounts the `gateway-config` secret at `/etc/claude/gateway.yaml` and passes the other three secrets as environment variables.